**Q: Using computer use in the Claude Code CLI on macOS, I want Claude to click an icon in the Dock. What do I have to allow? The Dock isn't an app I'd think to approve.**

Approve Finder. Computer use lets Claude control apps you approve for the session, and Finder is the approval that lets Claude click the desktop, the Dock, or a Finder window. When the approval prompt appears in your terminal for Finder, choose **Allow for this session**.

Read the warning before you do. Finder is an app with broad reach, so the prompt says it "Can open, change, or delete any file, and run apps and scripts." If the task doesn't need the desktop, the Dock, or a Finder window, you can choose **Deny** instead.